# Review comments: a cleanup plan for self-hosted Claude Managed Agents

A team that runs its own Claude Managed Agents servers proposed this plan:

1. Archive finished sessions and let them age out.
2. Delete the remaining sessions through the API, which removes all related data.
3. Stop the Docker Compose stack to clear workspaces.
4. Set `store.model_request_retention_days` to `0`, restart, and upgrade the servers later.

**On step 1.** Nothing will age out. The server doesn't delete a session for being old, and archiving doesn't change that. Sessions and history stay in the database until someone deletes them.

**On step 2.** The claim is too broad. The API delete removes the session and its history from the database, but the server keeps the ID, and it can refuse the request while the session is running. Database backups, exported logs and traces, and whatever the agent wrote to a memory store are untouched. If you move to Kubernetes, the session's `/workspace` volume can also remain afterward.

**On step 3.** A stopped stack removes no volumes. The `/workspace` files stay on the Docker host until the stack removes their volume, and everyone in the host's `docker` group can read them, private repository clones included.

**On step 4.** Reverse the order. An earlier release fails to start with this setting, so upgrade every server to the latest release, then set it, then restart. The value `0` stops the records that the server keeps of model replies and permanently deletes them from the database, usually within 2 hours of the last restart. Backups retain their copies, and the server can no longer find the session behind a reply.